Claude usage credits, which cover use beyond a Pro, Max, or Ultra plan's limits, generally expire 12 months after the purchase date when purchased on or after December 7, 2026. The rule applies to one-time purchases, usage bundles, and auto-reload purchases. Unused credits are removed from the balance when they expire. Credits purchased before December 7, 2026 don't expire. Expiration dates may vary in certain countries; the Consumer Credit Terms have more information.